**Q: I have a bunch of Claude Code subagents and Claude keeps delegating to the wrong one. Should I just write much longer descriptions?**

Make them more specific, and watch the length. Claude uses each subagent's `description` field to decide when to delegate, so every description should single out one subagent clearly enough that a task routes to the right one.

Length is limited by a shared budget: keep your subagents' combined descriptions within 15,000 tokens. Built-in subagents don't count toward that total, and Claude Code shows a warning when yours exceed it. Move the detail into each subagent's system prompt, which loads only when that subagent runs.

A short, targeted example:

```yaml
description: Debugging specialist for errors, test failures, and unexpected behavior. Use proactively when encountering any issues.
```